**Losing recent reasoning again and again**

A chat product on Claude Opus 5.5 compacts on the client whenever history gets long and always preserves the latest ten turns. Each compaction forces it to remove thinking from those ten turns, because preserved thinking in the Claude API ties a block to the history that preceded it. The loss is recurring. One alternative to compare against is `drop_block`, which keeps serving while dropping reasoning after the edit point. The repeated strip is the price of a rolling keep-last-N scheme.